`narrative.md` offers two reading routes during a `/claude-api hillclimb` run on a Claude-powered app. With the full report viewer, the NARRATIVE panel renders the file; without that viewer, the file is opened directly. By either route, a returning user or a resumed session sees the state of play in one screen, provided the file has been kept current. The status table at its top is the per-round record, and it is written to disk even when the run is headless.